A single-tenant deployment can lose its one-customer billing limit without any change to its code. It is enough for the environment to contain an API key that the client then sends. The Claude API uses that key to authenticate the call, so the restriction attached to the customer's OAuth access token from Linked billing, in the Claude Platform OAuth beta, doesn't cover it. The variable to look for is `ANTHROPIC_API_KEY`: the exposure exists in every process where it might sit next to a customer's token.